The clinical trial protocol skill in Anthropic's `anthropics/life-sciences` repository includes an example abbreviation list for the protocols it drafts, and several entries concern safety. AE stands for Adverse Event and SAE for Serious Adverse Event. SUSAR is expanded as Suspected Unexpected Serious Adverse Reaction. CTCAE means Common Terminology Criteria for Adverse Events, while MedDRA means Medical Dictionary for Regulatory Activities. SOC is System Organ Class, and DSMB is Data Safety Monitoring Board. These entries appear under Section 10.14 in the skill's Step 4 file, `04-protocol-operations.md`.